A latecomer to a homeowners' association meeting asks for the automatic recap to begin now. The freelancer who built the association's Windows meeting app needs that request to be answerable with either yes or no.

The Zoom Meeting SDK for Windows fires `onSmartSummaryStartRequestReceived` when another user asks to start Smart Summary, Zoom's AI-generated meeting summary feature. It passes an `IMeetingApproveStartSmartSummaryHandler*` that offers three methods for the job: `GetSenderUserID()` returns the requester's ID, `Approve()` accepts the request, and `Decline()` turns it down. In the Zoom plugin from Anthropic's knowledge-work-plugins repository, the example checks the handler for null and then approves, noting the alternative in a comment:

```cpp
void onSmartSummaryStartRequestReceived(
    IMeetingApproveStartSmartSummaryHandler* handler) override 
{
    if (handler) {
        unsigned int requesterId = handler->GetSenderUserID();
        handler->Approve();  // or handler->Decline();
    }
}
```

The freelancer can connect a yes button to `Approve()` and a no button to `Decline()`.